The manual agentic loop, where your code calls the Claude API and executes tools itself, is the recommended choice over the SDK tool runner (beta) when tool calls need human-in-the-loop approval. Staying on the runner remains possible. In that case the approval check goes inside the tool's run function, which returns a "user declined" result and skips the real work when approval is refused. This in-function gate works in every SDK that has the runner, which is not true of denying a call from the runner's loop.